**Actions that make Claude Code write a settings file**

Answering "Yes, and don't ask again" when Claude Code asks permission for a Bash command is a standing approval, and it causes Claude Code to write `.claude/settings.local.json`, the project local settings file. Saving a user setting like the theme has a similar effect on a different file: `~/.claude/settings.json`, the user settings file in your home directory. Neither file has to wait for those actions, since you can also make them yourself.